**Do all seven EFS roles reach into `safeguards-data/`, or just some of them?**

The extension applies to five. In Enterprise Frontier Safeguards (EFS, in beta) customer-owned storage on Amazon S3, the IAM roles ending in `ingest`, `read`, `maintenance`, `media-erasure` and `verify` have permissions that also apply to the same prefixes under `safeguards-data/`. For example, `ingest` writes under `slab/`, so its permission also covers `safeguards-data/slab/`. The `transcripts` and `review` roles aren't among the five.

The bucket's lifecycle rules and its bucket policy cover the `safeguards-data/` prefixes too. If you build the resources with your own tooling, copy those settings from the CloudFormation template so these paths are included.